"How did you get it to find that race condition?" a teammate asks Amara in the team channel. She begins typing a long explanation of her approach to Claude Code and starts collecting documentation links.

The Claude Code champion kit, written for engineers who help colleagues adopt the tool, says the most useful response is the prompt she actually used. Her teammate will learn more by running it against his own problem than from any description. Amara can reply: I asked, "The test in @tests/scheduler.test.ts is flaky — figure out why." Try the same phrasing on your test.

When a feature is what unblocks someone, she should name it directly. "Try plan mode—press Shift+Tab until you see it" is more useful in the moment than a documentation link, and a person who needs more depth later will find it on their own.